**Fetches that succeed with an empty allowlist**

An empty or unset `allowedEgressHosts` normally makes the Claude tab of Claude Desktop on third-party (3P) refuse every fetch. One setup changes that. The list and the sandbox stop governing fetches, and a server you run chooses every destination, private addresses and redirect targets among them. Users and Claude continue to see the familiar Web Fetch tool in both the Claude and Code tabs. This is the result of routing Web Fetch through your own MCP server, done by adding `replacesBuiltinTools` to its `managedMcpServers` entry.